# Four events that end something in a preview loop

Live previews in Claude Managed Agents (beta, header `managed-agents-2026-04-01`) are built from `event_start` and `event_delta` events on a connection that opted in with `event_deltas[]`. Four other event types mark endings, and each ends a different thing.

| Event | What it ends | Client action |
| --- | --- | --- |
| `agent.message` | One preview | Replace the preview with this content |
| `span.model_request_end` | The deltas of one model request | Close any leftover previews |
| `session.status_idle` | Reading a session-level stream for this turn | Leave the loop |
| `session.thread_status_idle` | A session thread's turn | Leave the thread loop |

The buffered `agent.message` is the authoritative record of the response. In Python, where `previews` is a dictionary of snapshots keyed by event ID, one call removes the preview and produces the content to render:

```python
preview = accumulate_managed_agents_event(previews.pop(event.id, None), event)
```

`span.model_request_end` matters when a turn errors or is interrupted, because the buffered message might then never come. This event still arrives and tells the client that no further deltas will follow. Anything remaining in the dictionary is closed, and `previews.clear()` empties it.

The two idle events belong to different loops. A loop over the session-level stream can break on `session.status_idle`. A multiagent session also has a stream for each session thread, and a loop over one of those breaks on `session.thread_status_idle`, which is emitted once the thread's turn completes and the thread goes idle.

The first two rows work the same way on either kind of stream. Preview events have an identical shape on both, so the logic for accumulating fragments and reconciling them with the buffered message needs no changes. Each open connection gets its own accumulator instance.